**Worked Example: Colitis in an Immunotherapy Trial**

Suppose a participant in a hypothetical immunotherapy study is hospitalized with colitis, and the study's protocol was drafted with Anthropic's clinical-trial-protocol skill (anthropics/healthcare repository), whose output is preliminary and needs expert review.

Colitis is on the skill's list of events of special interest for drugs and biologics. It sits among the immune-related events for immunotherapy, with pneumonitis, hepatitis, endocrinopathies, dermatitis and neuropathies. The same list includes infusion reactions (hypersensitivity, cytokine release syndrome), organ-specific toxicities (cardiotoxicity, nephrotoxicity, hepatotoxicity, neurotoxicity), hypersensitivity reactions such as anaphylaxis and, for oncology interventions, tumor lysis syndrome.

The site first builds the adverse event record. It notes the participant's words, translates them to a medical term and enters the start date. It assigns a Common Terminology Criteria for Adverse Events (CTCAE) Grade between 1 and 5 and marks seriousness "Yes", since hospitalization is a serious adverse event (SAE) criterion. The investigator picks one of Not Related, Unlikely, Possible, Probable or Definite. Action taken and treatment given are recorded, and the outcome stays "ongoing" until it becomes resolved, resolved with sequelae or fatal. A stop date is added on resolution or stabilization.

Coding uses the Medical Dictionary for Regulatory Activities (MedDRA) in the version the protocol names, for example 25.1. The event receives a Lowest Level Term and a Preferred Term, and a System Organ Class supports analysis.

The SAE form repeats the term, dates, outcome, grade, relationship and action taken. It adds the study ID, initials, age, sex, the criterion met, expectedness, concomitant medications and procedures, and the investigator's narrative. New information prompts follow-up reports, and the final report comes when the colitis resolves or stabilizes.